**Briefing for Platform Administrators: Questions About Oracle's AIDP Agent for Claude Code**

*What is this briefing about?*
It concerns the Oracle AI Data Platform Workbench Engineer Agent, a Claude Code plugin whose maker is Oracle. AIDP stands for Oracle AI Data Platform. The answers below follow the plugin's marketplace listing.

*What tool does the plugin run through?*
It runs via the `aidp` CLI (command-line interface), which is Oracle's official one.

*Does the plugin reach beyond queries and tables into administration?*
Yes. The listing states that it governs the platform, and it gives four items under that heading:

- roles
- the credential store
- Delta Sharing
- audit logs

*Is anything offered for version control or machine learning work?*
After governance, the listing adds three more areas. They are native Git, bundles, and MLOps/MLflow, where MLOps means machine learning operations.

*How should an administrator sort these items?*
Two lists and one tool cover it. Governance of AIDP takes in roles, the credential store, Delta Sharing and audit logs. The further coverage takes in native Git, bundles and MLOps/MLflow. The official Oracle `aidp` CLI is how the plugin runs.

*Whose description is this?*
These capabilities are the ones claimed in the listing for Oracle's plugin in the Claude plugin marketplace.